**What does Human Review have to do with attaching my bucket?**

*Hi all. I expected storage errors from the attach call, but I got `approval_required` and someone told me it's about human reviewers. Is that right?*

They're right. The Admin API request that attaches External Storage (your customer-owned bucket) to a workspace can return `approval_required`, and that code is tied to Anthropic's approval to turn off Anthropic Human Review in Enterprise Frontier Safeguards (EFS, in beta). Getting that approval is covered under setting up EFS on Claude Platform.

Don't confuse it with the two codes about approval for customer-owned storage itself. `grant_required` (400) means that approval doesn't cover the workspace, and `authorization_check_unavailable` (503) means it couldn't be checked at that moment.